**`mcp__gitlab` in `--allowedTools`**

`mcp__gitlab` is the tool entry to check when a Claude Code job in GitLab CI/CD (beta) can't write comments or open merge requests. It has to be enabled in `--allowedTools`, the Claude Code CLI flag that lists the tools allowed for the run. This command includes it alongside `Bash`, `Read`, `Edit` and `Write`:

```bash
claude -p "Review this MR" \
  --permission-mode acceptEdits \
  --allowedTools "Bash Read Edit Write mcp__gitlab"
```